An app that handles only document citations and later adds search results meets a spelling change in the Claude API C# SDK. For plain text, PDFs and custom content, the accessor names on the `TextCitation` union contain singular `Citation`: `TryPickCitationCharLocation`, `TryPickCitationPageLocation` and `TryPickCitationContentBlockLocation`. For search results and web search results, the word turns plural, giving `TryPickCitationsSearchResultLocation` and `TryPickCitationsWebSearchResultLocation`.

```csharp
if (citation.TryPickCitationPageLocation(out var page))            // singular
    Console.WriteLine(page.CitedText);
if (citation.TryPickCitationsSearchResultLocation(out var result)) // plural
    Console.WriteLine(result.CitedText);
```